**How to add a repository to a Claude Tag Bundle without losing entries**

Update Bundle Repositories, part of the Claude Tag API (beta, Claude Enterprise organizations only), replaces whole lists. A Bundle has two of them: `repositories` for write access and `read_only_repositories` for read-only access. Any entry missing from a list that you send is removed, even one that a person added in claude.ai. These steps keep such entries in place.

1. **Read first.** Call Get Bundle Repositories. Both lists come back in a single unpaginated response, each sorted by Unicode code point without regard to case.
2. **Trust the names you just read.** GitHub's current names are used, so a renamed repository or organization may look different from your saved copy.
3. **Merge.** Combine your new entry with every current entry that should stay.
4. **Send only the list you're changing.** An omitted field leaves its list alone.

If the read returned `acme/api` with write access and you want to add `acme/web`, the JSON body is:

```json
{"repositories": ["acme/api", "acme/web"]}
```

There is no need to sort or deduplicate, since the replacement ignores order, letter case and repeats. Watch for a merge that yields nothing: an empty list clears the list, and so does `null`.

5. **Handle stale names.** A `400` with `repository_renamed` means that your list held a repository's former name. Look in `error.details.current_names`, which maps each former name to the current one, substitute those names and resend.

The change does reach Claude sessions that are already running, though not immediately, so a check made right after the request may not show it in a session yet.